A contractor for a vineyard-monitoring service is asked to check a backup from her own laptop, but nobody remembers the database's name or which login owns it.

For self-hosted Claude Managed Agents on Kubernetes, both are in the connection string, which names the database and the role. She opens the server values file and looks in this order:

1. `migrate.database.url`
2. `database.url`, if the first isn't set

Two edits prepare the string for the test. She leaves out any password, because the load command prompts for it. If the string includes a certificate path, she points it at a copy of the certificate on the machine she is working from.

The database and role names then fill in `CREATE DATABASE <database>_restored OWNER <role>;`. For the load itself, she changes the database in the string to `<database>_restored`. No server is ever started on that second database.